Canonical lowercase values are the safest choice for one field in TestDino's release tools, according to the `testdino-releases` skill of the TestDino plugin in the anthropics/claude-plugins-community repository. A display-form value is also accepted for that field, so Claude has two valid ways to fill it when working with releases (milestones) in a TestDino project. The field this advice applies to is the `type` parameter.